**A code reviewer wrote "just enable the SDK's debug logging" on my pull request. I can't find it in the Anthropic C# SDK. Am I missing something obvious?**

You're not missing anything: the Anthropic C# SDK has no logging option. Request logging is something you add yourself as middleware.

It takes two steps. First, write the logging middleware with `Handler.Create()`. Second, put it in the `Handlers` property at the point where you create your `AnthropicClient`.

You can answer the reviewer that no switch exists to flip, and that a logging middleware built with `Handler.Create()` and set in `Handlers` at client creation is how requests to the Claude API get logged from C#.